Nine more months of reliable knowledge, up to October 2026 instead of January 2026, come at the same base price of $2 / $10 per million input / output tokens. Context stays at 1M tokens and max output at 128K. Thinking differs, though: the adaptive mode is always on, and the Claude API default for `effort` is `medium` where it had been `high`. That is the result of replacing Claude Sonnet 5 with Claude Sonnet 5.6.